**Why does every Managed Agents snippet in Java have `.beta()` in the middle? Can I drop it?**

Keep it, because it is part of the path to the resource. In the Anthropic Java SDK, the Claude Managed Agents resources sit under the beta namespace of the client:

```java
client.beta().agents()
client.beta().sessions()
client.beta().environments()
```

Each one has a `create` method. `agents()` makes the persistent agent that holds the model, system prompt and tools, `sessions()` starts a session for an agent that already exists, and `environments()` creates an environment. The package names follow the same pattern: `EnvironmentCreateParams`, for example, is imported from `com.anthropic.models.beta.environments`.